**Q: I tried to continue a conversation with `previous_message_id` on the Claude Messages API and got a 404. How do I pick the conversation back up?**

If `error.details.error_code` is `thread_not_found` (HTTP 404), the API found no usable Thread state for the `previous_message_id` you sent. A Thread is continued by naming an earlier response in `previous_message_id`, and here there is no usable state to continue from.

Recover by starting a new Thread. Replay the full conversation to `POST /v1/messages` and include this field in the request:

```json
"thread": {"type": "create"}
```

Don't confuse this with `thread_already_continued` (HTTP 400). That code means the named response was already continued once, and its fix is to continue from the Thread's most recent response `id`.